A bootstrap server for Claude Desktop on 3P cannot use its own response to switch the bootstrap fetch off, change the URL it is fetched from, or name the identity provider for the bootstrap sign-in, because the app disregards those keys there. The Admin Console does not offer them either. That leaves two places to set them: an MDM profile and the local configuration file. The keys under this restriction are `bootstrapEnabled`, `bootstrapUrl` and `bootstrapOidc`.